A home-grown verifier at a game studio fetched a half-filled block of hashes from the Access Transparency log yesterday. Today the identical URL returns `404`, and the developer fears data has vanished.

This can be normal behavior for the transparency log, which is in beta for eligible Access Transparency customers. Its Compliance API serves hash blocks, called tiles, at `GET /v1/compliance/transparency_log/tile/{level}/{index}`, and an unfilled one is addressed with the suffix `.p/{width}`. After the tile fills, that earlier partial address may answer `404` while the full tile is available.

The C2SP tlog-tiles specification, which the log follows, makes the client responsible for the fallback. The studio's verifier should request the full tile when the partial form returns `404`. Standard tlog-tiles clients include this step already.